**What's the HIPAA status of fast mode on Claude Platform, and which endpoint does that status cover?**

Fast mode is eligible for HIPAA readiness. It is the option that runs a supported Claude model, such as Claude Opus 5.5, with a faster inference configuration for up to 2.5x higher output tokens per second.

The applicable endpoint is `/v1/messages`, the Messages API, called with `speed: "fast"`. That same endpoint is the one covered by fast mode's other data handling status, eligibility for zero data retention (ZDR). The ZDR eligibility carries restrictions for Covered Models, while the HIPAA status is listed simply as eligible.